**Q: My business is an S-corp, I think. How does the tax-season-organizer skill handle self-employment tax for someone like me?**

It tells Claude to ask you to confirm your business structure before running any calculations. The skill belongs to Anthropic's small-business plugin, and its gotchas.md file says that for S-corp shareholders, self-employment (SE) tax applies only to W-2 wages, not to K-1 distributions. Applying SE tax to an S-corp owner's full income is listed there as a bad pattern.

If the structure is still uncertain, Claude is instructed to default to sole proprietor math and to note that assumption. The plugin's README says it does not provide tax advice, and that outputs should be reviewed by you and, where appropriate, a qualified professional.